Work on a presentation can draw on more than the deck itself: a workbook in Excel, a document in Word, or messages in Outlook. One conversation with Claude can reach across the open deck, workbook, document, and inbox. That is possible because context is shared among the Claude add-ins for Excel, Word, and Outlook and the one for slides, Claude for PowerPoint.